**Our team ships Claude tools from Java, Ruby and PHP services. Can we write one style guide for declaring tool input schemas, or does each SDK work its own way?**

Plan on three short chapters, because the beta tool runner (the SDK helper that automates the tool-calling loop) gets its schema differently in each language.

- **Java** generates the JSON schema from an input class annotated with `@JsonClassDescription` and `@JsonPropertyDescription`, which you pass to `BetaRunnableTool.of`.
- **Ruby** converts an `Anthropic::BaseModel` subclass into JSON schema. The tool class names it with `input_schema`.
- **PHP** is the one where you write the JSON schema by hand, as an array inside the `definition` argument of `BetaRunnableTool`.

So the single numeric parameter below is declared as a field, a typed declaration and a schema array respectively:

```java
@JsonPropertyDescription("First number")
public double a;
```

```ruby
required :a, Integer, doc: "First number"
```

```php
'a' => ['type' => 'number', 'description' => 'First number'],
```